Skip all approvals, a permission mode for tasks in Claude Desktop, was extended in v20.10192.0 (2026-12-29) for third-party (3P) deployments that the Enterprise Admin Console managed. In tasks there, it also covered Claude in Chrome from that version on. In addition, where `autoModeEnabled` was `true` and the model supported Auto mode, Claude no longer asked about most websites.